**About 100 words always, under 5k words on trigger**

Only about 100 words of a Claude skill, its name and description, sit in context at all times. The body of the skill's SKILL.md file, kept below 5k words, arrives once the skill triggers, and bundled resources such as scripts, references and assets follow only as Claude needs them. Loading in these three stages serves to manage context efficiently. The skill-creator guide, kept in the plugin-dev plugin for Claude Code, names the principle progressive disclosure.